**Who writes agent skills: non-developers on skills.sh**

skills.sh is a registry where developers discover and install agent skills. Andrew Qu, Chief of Software at Vercel, built it on top of Anthropic's open Skills spec. Vercel is a platform for building and deploying web applications and agents. A skill packages knowledge or a process so that an AI agent can draw on it.

When Anthropic asked Qu in an interview what had surprised him most about what people were building, he pointed to the authors. Some of the most popular skills, he said, are written by non-developers. In his words: "Skills have opened up the door for non-technical people with a background in a specific field to contribute to the AI ecosystem."

His example was a marketer who had never written a line of code until he got access to Claude Code. The marketer went on to write a skill covering everything he knows about his field, including SEO, audits, backlinks, and when to look for what. Qu counted this author's work among his favorite skills. At the time of the interview, Qu said, the marketer had a couple of skills in the top 100 on skills.sh and was one of the few authors who isn't a developer-tools or framework person.

Marketing was not the only field represented. Qu reported seeing legal skills and sales skills too, and said that for any process someone wants to embed into an agent, he had seen people make a skill. He rated these among the best and most novel use cases, especially as coding agents get so good at coding that they need to get better at other things as well.